Eval results of any origin can feed a hillclimb report, because the renderer that builds `report.html` is indifferent to how its input was gathered. It consumes a dict in the shape of the hillclimb state schema (v2). Code that supplies the dict is called an adapter, and it has a single obligation: accept a path and hand back that state. The signature of that contract is `adapter.load(path) -> dict`.